A community radio station's volunteer developer sees the word "legacy" beside Claude Opus 4.8, the model behind the station's show-notes writer. He has no free weekend for months and fears the tool could stop tomorrow.

Legacy does not mean switched off. The status of Claude Opus 4.8 is "Active (legacy)", so `claude-opus-4-8` can still be called. The model was released on May 28, 2026, and its retirement is committed to come not sooner than May 28, 2027, a year after release. That date is an earliest bound, not an announced shutdown day.

He can leave the show-notes writer running and plan the work for a quieter stretch. Anthropic advises developers to consider migrating to Claude Opus 5.6, the current Opus model, and a migration guide describes what changes when moving from Claude Opus 4.8.